A member with the "Custom" role in a Claude Enterprise organization can raise their own level of access if one particular admin permission is granted to them. It lets them create and edit groups and roles, rewrite the definition of the very role they hold, and switch on Owner access, a beta permission that supplies every admin permission an Owner has. That permission is Identity & Access at the "Can manage" level, and for this reason only trusted security and IT administrators should receive it.